The Oxylabs Web API plugin, made by Oxylabs, carries the developer tier "Verified" in the Claude marketplace. A Verified plugin is one that comes from a developer whose identity Anthropic has verified, so the label on this web search, page reading and company lookup plugin refers to the identity of its developer.